# Decision guide: filling in Primary Owner email in Claude for Government

When a tenant administrator adds an organization (a workspace with its own users, seats and settings) in Claude for Government, the form includes **Primary Owner email (optional)**. The field creates an account for the organization's first Primary Owner, so the choice depends on who that person is.

**Fill it in only when both conditions hold:**

- The person has no account in your tenant yet.
- The address is on one of your tenant's verified domains.

Claude for Government sends no invitation when it creates this account. You have to tell the person where to sign in.

**Leave it blank in other cases**, such as when the intended Primary Owner already has an account in the tenant or when you have not chosen anyone. You then manage the organization yourself. Once people have joined, you can make one of them Primary Owner on the organization's **Users** page.

**Managing without a Primary Owner.** Click the organization's name on the **Organizations** page to open its organization admin view. There you act as an Owner of that organization and can manage its users, seats and settings.

**Changing the role later.** A tenant administrator can grant or remove the Primary Owner role on the organization's **Users** page. The exception is an organization that manages its own billing account, the credit and seat pool that funds it. The ability to grant or remove the role applies only when the organization does not manage that account itself.